`401 invalid_token` is an error that can occur in the middle of a claude.ai chat that uses the QuickDesign MCP connector. The QuickDesign skill's troubleshooting guide says the likely cause is that refresh-token rotation hit a race. Because claude.ai will refresh the token automatically on the next call, the guide's fix is simply to retry the same prompt.